**Claude Opus 5.6 is a Covered Model on Agent Platform**

Claude Opus 5.6 is the default Opus model for Claude Code on Google Cloud's Agent Platform (formerly Vertex AI), and it is a Covered Model. Using it means you must share its prompts and responses with Anthropic, and those shared prompts and responses are retained for at least 30 days. The exception is a project that Anthropic or Google has confirmed can use Claude Opus 5.6 with zero data retention.